After Claude Desktop on third-party (3P) has crashed, a device may still hold unencrypted crash dumps that can contain conversation text or a credential, along with crash reports that were never sent. Removing them starts with quitting the app. In its application-data directory, the dumps to delete are the files ending in `.dmp` under `Crashpad/`, `Crashpad-local/`, and `Crashpad-log/`. The unsent reports go away when the `sentry/queue/` folder is deleted.